A florist setting up an AI assistant for her shop expects the first screen to tell her which accounting package to sign up for, and she is wary of being steered. Anthropic's small-business plugin for Claude, published in the `anthropics/knowledge-work-plugins` repository, is written not to do that. Its connector neutrality rule, kept in `shared/connector-neutrality.md`, sets a short instruction for onboarding: "Ask, never recommend." A connector is the link between the plugin and one of the owner's business tools. During setup, onboarding asks the florist what she uses for bookkeeping, for customers and for mail, and it does not propose a vendor. The rule describes this as Anthropic's positioning for the plugin: the owner's tool set decides what gets called, and the plugin never decides which vendor an owner should have.